# Decision guide: write the agent loop yourself or call `send_query`

The Claude Cookbook's observability agent notebook (September 12, 2025) shows two ways to question GitHub with the Claude Agent SDK for Python and the GitHub MCP (Model Context Protocol) server.

**Write the loop when you want the options and messages in your own code.** You construct `ClaudeSDKClient`, send a prompt with `query`, and iterate over `receive_response()`. Below, `github_mcp` is the dict that launches the GitHub server in Docker, and `prompt` is your request.

```python
messages = []
async with ClaudeSDKClient(
    options=ClaudeAgentOptions(
        model="claude-opus-5-5",
        mcp_servers=github_mcp,
        allowed_tools=["mcp__github"],
        disallowed_tools=["Bash", "Agent", "WebSearch", "WebFetch"],
        permission_mode="acceptEdits",
        setting_sources=[],
    )
) as agent:
    await agent.query(prompt)
    async for msg in agent.receive_response():
        messages.append(msg)
print(messages[-1].result)
```

With this form, display is your job. The notebook calls `print_activity(msg)` inside its own loops for live feedback, and calls `reset_activity_context()` and `display_agent_response(messages)` afterwards.

**Call `send_query` when you want minimal code.** This async function comes from the Cookbook's own `observability_agent/agent.py` module, which wraps the observability pattern for reuse.

```python
from observability_agent.agent import send_query

result = await send_query(
    "Check the CI status for the last 2 runs in anthropics/claude-agent-sdk-python. Just do 3 tool calls, be efficient."
)
```

It uses those same `utils.agent_visualizer` helpers internally. The context reset happens at the start of every query, activity prints as the agent works, and the `display_result` parameter controls whether `display_agent_response()` renders the answer.

**For a follow-up question,** `send_query` needs one extra argument. Passing `continue_conversation=True` on the later call makes the exchange multi-turn, for instance to ask about flaky tests after a first call about CI status.